A general counsel at a logistics company is short on time. One chapter of the employee handbook is mid-rewrite, so she asks that it be left out when the policies are compared with a new rule. She expects either pushback or silent agreement.

The policy-diff skill of the regulatory-legal plugin, in Anthropic's claude-for-legal repository, prescribes neither. When a user excludes a policy section, requirement or category, the skill tells Claude to do it, because the user owns the scope. It also tells Claude to flag the exclusion loudly and permanently with this banner:

> ⚠️ SCOPE LIMITATION: Section [X] excluded at user request. This diff does not reflect the full policy. Gaps in the excluded area are NOT identified.

The banner goes above the header and is carried to every downstream artifact, so later readers of her results see the limit too.